Text that looks as if Anthropic inserted it may really have been typed by a user. In Compliance API transcripts, available to Claude Enterprise organizations, the XML-style wrappers around Anthropic's added notes and session context are characters a person can also enter in a message. Reviews and automated scans should cover tagged content and should not infer its writer from the mere presence of `<system-note>` or `<session-context>`.